After three and a half hours on a fix, a contractor looks for where to record the time and move the ticket into another sprint. In the design set out by the Canopy build plan, both are in the issue detail panel's sidebar. The plan, `prompts/canopy/BUILD_PLAN.md` in Anthropic's archived repository anthropics/riv2025-long-horizon-coding-agent-demo, specifies a JIRA-like app.

The sidebar is 200px wide and sits on the right of the panel. Its fields are Assignee, Reporter (usually read-only), Priority, Labels, Sprint, Epic, Story Points, Due Date, Components and Time Tracking. Time Tracking holds an estimate such as "2h" or "1d", time spent such as "3h 30m", and a log work button. The Sprint dropdown moves an issue between sprints. A custom fields section appears if any are defined, and the created and updated timestamps are at the bottom.